**Q: Before I plan a large export through the Amazon Redshift Data API, what size and time limits will I hit?**

The one most relevant to an export is result size, which is capped at 500 MB after gzip compression. For larger results, use `LIMIT` or `UNLOAD` to S3. The `redshift-api` skill reference in Anthropic's claude-tag-plugins repository also gives these quotas:

- Active statements (`SUBMITTED`/`STARTED`): 500 per cluster or workgroup
- Query string size: 100 KB
- Result row size: 64 KB
- Result retention: 24 hours
- Statement duration: 24 hours
- Statements per `BatchExecuteStatement`: 40
- `ClientToken` idempotency window: 8 hours

`ClientToken` is the idempotency key: a retry with the same token inside that window returns the original `Id` instead of running twice.